Users labelling unknown counterparties in TRES Finance typically want to start with the most active ones. To put those at the top, each deduplicated address is ranked by its inflow fiat value and outflow fiat value added together, from highest to lowest. This ordering is part of the workflow in `tres-export-3rd-party-contacts`, the skill in the TRES Finance plugin for Claude Code that exports unidentified 3rd-party addresses to an XLSX workbook.